A junior programmer has her connection to a live Zoom meeting working, and messages are pouring in. Sound, picture and text all land in the same callback, and she needs a tidy way to separate them.

The example code for Zoom RTMS (Realtime Media Streams) in the Zoom plugin for Claude, from Anthropic's knowledge-work-plugins repository, handles this in two stages. It parses each WebSocket message as JSON, then uses a switch on `message.type` to send it to a dedicated function.

```javascript
ws.on('message', (data) => {
  const message = JSON.parse(data);
  handleRTMSMessage(message);
});

function handleRTMSMessage(message) {
  switch (message.type) {
    case 'audio':
      processAudio(message);
      break;
    case 'video':
      processVideo(message);
      break;
    case 'transcript':
      processTranscript(message);
      break;
  }
}
```

Three types are routed: `'audio'`, `'video'` and `'transcript'`. Each has its own handler, so her audio decoding, video decoding and caption logic stay in separate functions.